A nanny wakes up feverish and goes to work anyway, because asking for a paid day off feels too dangerous. Ai-jen Poo, president and co-founder of the National Domestic Workers Alliance (NDWA), explained that fear in Anthropic's case study: "Every time you're asking for something, you are risking potentially losing your job." She described domestic work as a "wild west" with no clear work agreements and little job security. NDWA had spent decades building a response, through know-your-rights trainings, sample contracts, and one-on-one guidance. The gap was timing. That collective wisdom can't always reach a worker at the moment they need it most, alone and unsure, often late at night. Ask Aya, NDWA's AI support tool built on Claude, helps bring that wisdom to a worker facing such a moment alone.